**Adding a second host to an MCP tunnel on Docker Compose: new token and new certs, or reuse?**

Reuse them. With MCP tunnels for Claude Platform (research preview), a single tunnel token and a single set of certificates serve every replica of a Docker Compose deployment. Bringing up another VM takes three actions: copy the `mcp-tunnel/` deployment directory onto it, set `TUNNEL_TOKEN` in that host's shell, and start the containers.

```bash
cd mcp-tunnel
export TUNNEL_TOKEN=$(sudo cat data/tunnel-token)   # programmatic-access flow
docker compose up -d
```

If the tunnel was installed manually, without programmatic access, set `TUNNEL_TOKEN` to the value copied from the Claude Console. Each host needs its own export, because the compose file reads the variable from the host environment and has no default.